**`repository_limit_exceeded` (Claude Tag API)**

`repository_limit_exceeded` is the status `400` code that the Claude Tag API (beta, Claude Enterprise organizations only) returns when a request goes over a Bundle's repository limits. The message is one of two:

```text
a list to which the update adds an entry holds at most 1000 entries; `owner/*` in `repositories` grants a whole GitHub organization
```

```text
the bundle would hold access in more GitHub accounts, or to more repositories in one, than a bundle can
```

The fix is a list that's within the limits. One `owner/*` entry in `repositories`, the write access list, grants an entire GitHub organization.